`"pause_turn"`, when it appears as `stop_reason`, marks a Claude API turn as unfinished. Server-side tools such as code execution and web search run on Anthropic's infrastructure, where the API drives them with a server-side sampling loop. That loop has an iteration limit, and reaching it produces this stop reason. The work is not lost: the client can make another request, with the paused response appended to `messages` as an assistant message, and the server resumes where it left off.